Before writing an internal guide, a technical trainer at an investment bank wants to know how many functions the bank's private market data integration lists for Claude and how to recognize them by name. For PitchBook Premium in the Claude marketplace, the count is 23 tools, and every name begins with the prefix `pitchbook_`. Three of them are the search and profile tools:

```
pitchbook_search
pitchbook_get_profile
pitchbook_search_document_titles
```

The other 20 begin with `pitchbook_get_`, as `pitchbook_get_profile` does, and their names refer to subjects such as companies, deals, investors, funds and analysis. PitchBook Premium is for PitchBook clients, and the full list of 23 appears under "Tools" at claude.com/marketplace/plugins/pitchbook.